**Q: Did Boris Cherny really say it can make sense to retry an idea that already failed?**

Yes, in a specific context. Boris Cherny, creator of Claude Code, raised it in Anthropic's Office Hours interview with DoorDash's Andy Fang. He said that before LLMs (large language models), taking the same idea and trying it over and over was "sort of dysfunctional," because one should be learning instead. He observed that this had changed: something tried with an old model may not work, yet the exact same idea tried a couple of months later with a newer model might. His words were "Sometimes it just works," so he described a possibility rather than a guarantee, and he named no particular model versions.